Olumide has just changed a setting for a contractor whose Linux environment on Windows was ignoring part of the company's rules. The contractor still has the old session open, and Olumide wants to confirm the change before closing the ticket.

His change was the fix for a WSL (Windows Subsystem for Linux) distribution where Claude Code managed settings replace the Claude Desktop policy: he set `parentSettingsBehavior` to `"merge"` in the Claude Code managed settings that the distribution uses. To check that it worked, he has the contractor start a new session. Claude Desktop 18.19841.0 or later asks Claude Code whether it applies the policy values each time Claude Code starts in a Code session in WSL. If Claude Code still answers no and a limit is missing, the session continues and shows the policy message with `wsl:<distribution>`, which tells Olumide the problem remains.